**Picking a Skill by hand in PowerPoint**

Suppose you have a presentation open and want Claude for PowerPoint to run a specific Skill, meaning a reusable task recipe, rather than rely on Claude applying one automatically. Entering `/` in the sidebar brings up a list limited to Skills relevant to the current app, and you select the one you want. In PowerPoint, one example of a Skill chosen this way is `/deck-check`.